**There's a CA under Certificates on our Claude Enterprise MCP tunnel's page that nobody on the team recognizes. If the Owner revokes it, are we done?**

Possibly not. Work with an Owner through the "Revoke an unused certificate" procedure. It first rules out the explanation that the entry is an old certificate authority (CA) that one of your installs still serves.

If the CA is still unexplained after that check, also follow the response for a compromised MCP tunnel. That holds even when the Owner has already revoked the CA. A setup token's holder can add a CA to the tunnel until the token is revoked or expires, and revoking the token doesn't remove a CA that it added.